`user_profile_id` is the top-level body field that carries a user profile ID on Amazon Bedrock, attributing a Claude request to an end customer. Three conditions come with it. First, the AWS account must be linked to the organization holding the profiles before an ID is sent; that organization is a Claude API one or one on Claude Platform on AWS. Second, only certain Bedrock models and endpoints take the ID, and elsewhere it can return a 400. Third, a successful response doesn't confirm that the ID matches a profile.